Shoppers on a car dealership's website chat with a Claude assistant over many turns. The PHP backend uses the Anthropic SDK's `RefusalFallbackMiddleware`, which retries refused `->beta->messages` calls on a fallback model for providers without server-side support. One engineer keeps the accompanying tracking object in a static property that all shoppers share, and another proposes a fresh one for every message.

Neither matches the rule. That object is `BetaFallbackState`, and its scope is the conversation: create a single one per conversation and pass it under the `fallbackState` key of `requestOptions`.

```php
use Anthropic\Lib\Middleware\BetaFallbackState;

$state = new BetaFallbackState(); // once per conversation
// pass as: requestOptions: ['fallbackState' => $state]
```

Two shoppers therefore have two objects, and one shopper's later turns reuse the same one. On `MantleClient` (Amazon Bedrock) and `Foundry\Client` (Microsoft Foundry), the retry has to be written by hand.